**Q: Which fields does the `smart_classifier` listener in the claude-agent-sdk-demos email-agent demo ask Claude for? Are they all mandatory?**

It asks for five fields, and four are required. This is the JSON Schema that the TypeScript example passes to `context.callAgent`, the listener method that requests a structured answer:

```typescript
schema: {
  type: "object",
  properties: {
    category: { type: "string", enum: ["urgent", "newsletter", "personal", "work", "spam"] },
    priority: { type: "string", enum: ["high", "normal", "low"] },
    suggestedAction: { type: "string", enum: ["archive", "star", "label", "none"] },
    reasoning: { type: "string" },
    suggestedLabels: { type: "array", items: { type: "string" } }
  },
  required: ["category", "priority", "suggestedAction", "reasoning"]
}
```

`enum` restricts `category`, `priority` and `suggestedAction` to fixed values, while `reasoning` is a plain string. The string array `suggestedLabels` is missing from `required`, so it is optional, and the example checks that it exists before using it.